**`/workflow-authoring` and bundled skill availability**

`/workflow-authoring` is a bundled skill in Claude Code, meaning one of the prompt-based skills that Claude Code includes. It is available only when dynamic workflows are enabled. This makes it one of the few bundled skills that depend on a specific feature. Most of the bundled skills have no such dependency and are available in every session.